**Why the delete request comes last**

Because deleted sessions, memory, and configuration can't be recovered, the preparation happens up front. Claude is first switched off by locating the channel's `slch_` ID and setting `enabled` to `false`; an organization with a restricted compliance configuration can't change that setting and just locates the ID. The workspace's inherited value is checked next, since removal could turn Claude back on. A look at the channel in claude.ai and an export of needed transcripts follow. Only then does a Claude Enterprise organization send the channel delete request to the beta Claude Tag API.